To refer to one model by a single name across all providers in OpenTelemetry data, Claude Code offers `canonical_model`, introduced in version 2.1.345. That version's telemetry also reports what each request cost, its context window size, and an event when a plugin doesn't load. Hook authors who need the model and the size of the context window can read them too: since 2.1.345, tool, permission and Stop hooks are given `model` and `context_window.context_window_size`.